No API key has to be supplied to let Claude Code act on the eno.vn marketplace. An eno.vn account sign-in is what grants access, and requests go through an MCP server that eno.vn hosts. This is how the Eno.vn plugin, listed in the Claude plugin marketplace, is set up to connect.